**Specification: an approval handler for a Claude Managed Agents client**

This handler answers tool calls that wait for the application's decision. Each tool-use event from the agent normally carries `evaluated_permission`, the outcome of the permission check: `"allow"`, `"ask"` or `"deny"`.

**R1. One path for every waiting call.** A call waits either because its tool has the `always_ask` policy or because the `auto` policy, in which the server evaluates each call, produced no determination. The handler treats both cases alike and replies with a `user.tool_confirmation` event addressed to the call's `sevt_...` event ID.

**R2. Confirm only `"ask"`.** The API returns a 400 for a confirmation of any event whose `evaluated_permission` has another value. Calls that the server denied under `auto` fall into this group, and the client has no way to overturn them, so the interface offers no approve button for them.

**R3. Rejections may carry guidance.** A reviewer who rejects a call can add text, which the handler sends in the optional `deny_message` field. The agent reads it as the result of the rejected call and can take another route.

```json
{ "type": "user.tool_confirmation", "tool_use_id": "sevt_abc123", "result": "allow" }
{ "type": "user.tool_confirmation", "tool_use_id": "sevt_def456", "result": "deny", "deny_message": "Read .env.example instead" }
```

**R4. The idle event is not the only trigger.** A paused session ordinarily emits `session.status_idle` with `stop_reason.type` set to `requires_action`. With async tools, the wait is limited to the call that asked for confirmation, and `session.status_idle` might never come. A handler that opens its review prompt only on that event can leave such a call unanswered.